Inspector and the reference servers are a special case among the Model Context Protocol (MCP) SDKs and tools: they accept issues only. The general contribution path for an MCP SDK or tool runs from reading the contributing guide, to picking an issue, to opening a pull request. For Inspector and the reference servers, a contributor opens an issue and does not submit a pull request.